On Monday morning, the dispatcher at a plumbing company has three jobs waiting. He needs to read the messages the answering service took over the weekend, make sure someone calls back the customer with the leaking water heater, and change the on-call person because a technician swapped shifts and has a new phone number.

His answering service is Answering Service Care, and the company's plugin in the Claude plugin marketplace covers these tasks. According to its listing, the Answering Service Care plugin lets users check their Answering Service Care messages, set up follow-up To Dos, and update who is on call and how they are reached. Going by that description, the dispatcher could review the weekend messages, create a To Do for the water heater callback, and then set the replacement technician as on call with the new contact details.